**How to make a first run of nf-core/sarek 3.7.1**

Anthropic's Bio-Research plugin, kept in the GitHub repository anthropics/knowledge-work-plugins, has a nextflow-development skill that includes a reference file for nf-core/sarek, a variant-calling pipeline. The reference is pinned to version 3.7.1, so its `nextflow run` commands carry `-r 3.7.1`. When moving to a new version, it advises checking the sarek releases page (https://github.com/nf-core/sarek/releases) for breaking changes and updating the version in the commands.

**Step 1. Run the test.**

```bash
nextflow run nf-core/sarek -r 3.7.1 -profile test,docker --outdir test_sarek
```

The reference expects this to take about 20 minutes and to create aligned BAMs and variant calls.

**Step 2. Write a samplesheet.** The samplesheet is the CSV file passed to `--input`. Its columns depend on the files you start from. For FASTQ files, each lane of a sample gets its own row:

```csv
patient,sample,lane,fastq_1,fastq_2
patient1,tumor,L001,/path/to/tumor_L001_R1.fq.gz,/path/to/tumor_L001_R2.fq.gz
patient1,tumor,L002,/path/to/tumor_L002_R1.fq.gz,/path/to/tumor_L002_R2.fq.gz
patient1,normal,L001,/path/to/normal_R1.fq.gz,/path/to/normal_R2.fq.gz
```

For BAM/CRAM files, the header is `patient,sample,bam,bai` instead.

**Step 3. Call variants.** Germline calling on a single sample pairs `haplotypecaller` (GATK HaplotypeCaller) with `snpeff` (functional annotation):

```bash
nextflow run nf-core/sarek -r 3.7.1 -profile docker \
    --input samplesheet.csv --outdir results --genome GRCh38 \
    --tools haplotypecaller,snpeff
```

This command differs from the test in three ways. The profile is `docker` rather than `test,docker`, the output goes to `results` rather than `test_sarek`, and it adds `--input`, `--genome` and `--tools`.